A scheduled task in Claude Cowork runs work automatically at a set time. It is created by asking Claude or by opening Scheduled in the sidebar. This request schedules a custom skill the user saved earlier:

```
Set up a scheduled task: run /repurpose-webinar every Friday at 9am against the newest transcript in the Webinars folder, and write the blog, thread, and social drafts to that webinar's folder.
```

For the task to use a folder on the computer, the computer must stay on and awake with the Claude desktop app open.